typescript-lsp, Anthropic's TypeScript/JavaScript language server plugin for Claude Code, offers yarn in its README as an alternative to npm for installing the TypeScript language server. The yarn command for a global installation is:

```bash
yarn global add typescript-language-server typescript
```

It adds the same two packages that the README's npm command installs, namely `typescript-language-server` and `typescript`.